**Developers hit a sign-in limit on their first try**

Sign-in attempts to a Claude apps gateway are limited per IP address, so people sharing an address share one limit. That happens behind a common NAT or VPN egress, or when the load balancer is missing from `listen.trusted_proxies`. Repeated `client_ip` values in `result: rate_limited` audit events confirm it. Add the load balancer to that list where it belongs there, and increase `rate_limits` only afterward if sharing remains. Developers see `Too many attempts` on `/device`, `Request failed with status code 429` on older Claude Code versions, or `The gateway is limiting sign-in attempts right now` from `/login`.